# The same attestation on a manual and on an automatic control

In Anthropic's Security posture results, which the Compliance API returns per organization, an attestation has the value Completed, Accepted risk or Failed. Its effect on a control's entry depends on whether the control is manual or has an automatic check. The table assumes that the attestation is in effect.

| Attested as | Manual control | Automatic, check fails | Automatic, check passes |
| --- | --- | --- | --- |
| Completed | `attested_completed`, shown | `failed`, hidden | the check's status, hidden |
| Accepted risk | `attested_accepted_risk`, shown | `failed_check_accepted_risk`, shown | the check's status, hidden while the check passes on the accepted value |
| Failed | `failed`, hidden | the check's status, hidden | `failed`, hidden |

"Hidden" means that `attestation` is `null`. Manual controls display two kinds, Completed and Accepted risk, whereas automatic controls display only accepted risks. An automatic control also ties the attestation to a value: whenever the check reads a different value from the one the attestation was saved on, the attestation is not in effect.

One cell disagrees with the Security posture page. A failing check with a Completed attestation is Passed on the page, while the API rates it `failed` and reports `status` `failed` even if the check would have produced `review`.

The status `failed` consequently has several origins: a value that does not meet the recommendation, or an attestation that the response omits. The other status rated `failed` is narrower, since `review` marks only an automatic control whose value is looser than recommended. The entry has no field for the kind of control. For `failed`, look at `current_value`, where `null` identifies a manual control.